Medical questions, worries about money, and an email someone feels nervous about sending are all things people sometimes ask an AI even though they would not share them widely. That habit raises the question of what the AI ends up knowing. Claude Academy uses it as the starting point for its video tutorial "What does AI know about me?"